Your live app's homepage is on the proven domain `example.com`, and it has a registered redirect URI on `example.org`, which you've also proven. Adding `https://auth.example.org/return` in the Claude Console starts no review, because the address shares a proven domain with a URI the app already has. An address under `example.com` would pass the same way by matching the homepage. Both the added URI and the homepage need a proven domain under these Sign in with Claude (beta) domain rules.